To have Claude find a presentation by name, or start a new presentation, a user needs Google Drive connected to Claude in addition to Google Slides. That extra step exists because Claude, through the Google Slides plugin in the Claude marketplace, works on the decks a user links to. Searching by name and creating presentations are what the Google Drive connection adds alongside that plugin.